**I'm new to FP&A. Revenue beat budget and my manager wants to know whether we sold more or charged more. How does Anthropic's finance plugin separate the two?**

Its variance-analysis skill uses price/volume decomposition, which it calls the most fundamental variance decomposition. The method fits revenue, cost of goods and any metric expressible as Price x Volume.

```
Volume Effect  = (Actual Volume - Budget Volume) x Budget Price
Price Effect   = (Actual Price - Budget Price) x Actual Volume
```

In the skill's example, budget is 10,000 units at $50 ($500,000) and actual is 11,000 units at $48 ($528,000). The volume effect is +$50,000, the price effect is -$22,000, and the net is +$28,000 favorable. Per the skill, a qualified financial professional should review the analysis before it is reported.